Retrying a failed workspace create call can leave an organization with two workspaces. In the Admin API, for Enterprise Frontier Safeguards customer-owned storage (beta on Claude Platform), one error means the first call did create the workspace. The response's message gives the next step, typically an update to the workspace identified in `error.details.workspace_id`, though under Legacy Zero Data Retention (ZDR) that workspace is archived and replaced. The error that rules out resending is `workspace_created_incomplete`.